`user.define_outcome` is the default starting event for a Claude Managed Agents scheduled deployment (beta) whose runs each produce one deliverable, such as a weekly report, a compliance scan's findings file or a dataset. It goes in `initial_events` along with a drafted starter rubric, and sessions follow the same default. The alternative, `user.message`, suits runs that are conversational or have no checkable output.